**Q: First plugin here, and I'm torn between running the MCP server locally and pointing at a hosted one. When does each make sense?**

The plugin-dev toolkit's reference on MCP (Model Context Protocol) server types for Claude Code plugins gives criteria for two types that fit this choice.

Pick stdio (standard input/output, where the server runs as a local child process) when you are running local tools or custom servers, need the lowest latency, work with file systems or local databases, or distribute the server with the plugin.

Pick SSE (server-sent events) when you connect to hosted services, need OAuth authentication, use official MCP servers such as Asana or GitHub, or want automatic reconnection.